A loose legal citation, such as an ECLI, a CELEX identifier or a case number, can be resolved from Claude with the Legal Data Hunter plugin, according to its marketplace listing. The same plugin offers searching with hybrid semantic + keyword filters and retrieval of full document text from its legal database.